**Briefing: permission policies for custom tools in Claude Managed Agents**

An entry in the Claude changelog dated December 9, 2026, titled "Auto mode for custom tools", announced that custom tools on Claude Managed Agents can now take any permission policy, `auto` included. Anthropic released the change in beta. A custom tool is a tool that the developer defines and that the developer's own app runs, and its permission policy is a setting in the tool's definition.

**What `auto` does.** Under the `auto` policy, the server checks every call to the tool and reaches one of three outcomes. A call that the server judges safe is allowed. A call that it judges high-risk is denied. When the server can't tell which applies, it asks the developer. The check is made on each tool call, so the verdict belongs to an individual call and not to the tool as a whole.

**How it is enabled.** Auto mode is something a developer turns on. Custom tools default to `always_allow`, and a tool moves to auto mode when its definition sets `permission_policy` as follows:

```json
"permission_policy": {"type": "auto"}
```

**What stays with the developer.** Setting the policy does not move execution to the server. The app continues to run the tool, which means that it has to read the server's verdict on each call and act on it before running anything.